Startup trouble after upgrading self-hosted Claude Managed Agents on Kubernetes can trace back to an image that nobody rebuilt, and the symptom hints at which. Sessions with missing features, or sessions that never start, fit a custom sandbox image left at its old version. Sandbox pods unable to start, in a deployment that moves files in and out of sandboxes with the Files API, fit an absent `cma-filesync` image, which has to be built and pushed from the new archive.